Max effort, selected as `max` on the effort parameter that balances intelligence against token spend, can improve the performance of Claude Opus 4.8 in some use cases. Two cautions apply. The added token usage might bring diminishing returns, and the model can sometimes be prone to overthinking at this level. Intelligence-demanding tasks are where `max` is worth testing.